**Do MCP and custom tools need their own approval event? (Managed Agents, Rust)**

They do not. Whatever kind of call has paused in a Claude Managed Agents (beta) session, a Rust client replies in the same way, by naming the call and giving a verdict. This holds for calls streamed as `AgentToolUse`, as `AgentMcpToolUse` and as `AgentCustomToolUse`. Take the call's `id`, pick `Allow` or `Deny` from `BetaManagedAgentsUserToolConfirmationResult`, and pass both to `BetaManagedAgentsEventParams::user_tool_confirmation(id, decision)`. Send the resulting event to the session with `events.send`.